A market-intelligence team wants a browser chat where analysts ask research questions, follow up in the same conversation, and see what the assistant is doing while it prepares an answer.

The Chat SDK quickstart for Claude Managed Agents (beta) matches this design closely. It is a research analyst in a browser chat built with Vercel's Chat SDK. Each conversation is one persistent session, meaning one running agent instance that holds the transcript. The session streams its reply into the chat, and a live feed shows the tool calls as they happen, which gives analysts the visibility they asked for.

The complete, runnable application is in the `anthropics/claude-quickstarts` GitHub repository under `managed-agents/chat-sdk`. The Chat SDK renders the chat surface, and the managed session runs the agent loop server-side with its tools in a sandbox.